# Briefing for a new engineer: our tool-using agent and Resumable Messages

Welcome. The agent you're inheriting calls tools and writes long migration plans, and it uses Resumable Messages so that one assistant turn can run across several requests. A paused response returns a resumption token, and we send it back to continue. The feature is in beta and needs the `resumption-2026-10-08` header.

**Where it can run.** We call Claude Fable 5.1 on the Claude API. The same model list holds for Microsoft Foundry (hosted on Anthropic) and for both the Anthropic managed and the Google managed Claude Models on Google Cloud: Fable and Mythos in versions 5, 5.1 and 5.2; Opus 4.8, 5, 5.5 and 5.6; Sonnet 5, 5.5 and 5.6; and Haiku 5.5, all through the Messages API.

**Why pauses come early.** Our requests can't last 60 minutes. We set a shorter server timeout, which gets the API to pause sooner.

**What never happens after a refusal.** When `stop_reason` is `refusal`, the agent executes none of the response's tool calls. It also withholds the partial output of any block that was cut off. At other stops that output may be shown.

**What to study before extending it.** Don't assume that what you know of a feature carries over unchanged. Tools, message threads and the Message Batches API each have their own rules in combination with Resumable Messages. Refusals have separate rules, and so does server-side fallback, in which a different model takes over a turn that was refused. Read the matching rules before you add batching or fallback.